Step 2 of the Zoom plugin's Video SDK Unity runbook, "Confirm Required Credentials," lists what a Zoom Video SDK Unity integration needs. The Video SDK app credentials, meaning the SDK Key and Secret, are stored server-side. A session JWT token is generated by the backend. The session fields `sessionName`, `userName` and role type are resolved before the join. The runbook ships in the partner-built Zoom plugin in Anthropic's knowledge-work-plugins repository.